An engineer at a small animation studio finds that his assistant polishes a single prompt well but falls apart when asked to carry a ten-step job from start to finish. He wonders whether other teams have hit the same wall.

Magnific, the AI creative platform, did so before it built its agent on Claude. Francisco Castro, VP of Engineering at Magnific, described the orchestration models, the ones that plan steps and call tools, that the company used earlier: "Earlier orchestration models were fine for single-step prompt rewriting but struggled with long, multi-step creative tasks."

Castro named three ways they broke down: "They lost track of the brief across turns, called the wrong tool, or stopped before the job was done." Magnific's users had come to describe an outcome and expect the system to plan the steps, pick the models and finish the job.